The speed-to-lead skill in Anthropic's Small Business plugin has one rule shared by every reply to an inbound lead, whichever bucket (Qualified, Hot, Unclear or Out of scope) the lead falls into: "answer the actual question first." Its `response_patterns.md` file gives the reason directly, saying that everything else in the reply is secondary to proving a real person read what the prospect wrote.